A consultant installs a client's self-hosted agent sandboxes from the same code that worked elsewhere, and every incoming job is refused. The code is the openshell-policy reference in Anthropic's claude-quickstarts repository, built for Claude Managed Agents on NVIDIA OpenShell.

One cause to check is the work secret. The sandbox host decodes that secret to pick out the session token. According to the reference's ARCHITECTURE.md, an organization that issues no per-session secret gets every work item refused, so she should find out whether the client's organization issues one.

The same open point carries a second warning: the work secret's format is not documented. The host's decoding step relies on a format with no published description, which is why the document lists "The work secret's format" among the design's unresolved matters.